`upload_roots` lists the directories from which `BetaLocalFilePolicy` permits uploads in the browser toolset (`browser_toolset_20260801`) of the Anthropic Python SDK, as in `upload_roots=["/task/uploads"]`. Create those directories first, because a missing root grants nothing. Two further rules apply to what is inside them. A file has to exist in order to be uploaded, and a symlink below a root must be relative and must stay in that root.